**Q: A customer wants to read the exact role policies before setting up an Amazon S3 bucket for Enterprise Frontier Safeguards. Is there something they can look at in advance?**

There is. The Amazon S3 setup for a customer-held bucket in Enterprise Frontier Safeguards (EFS) uses seven roles and comes as a CloudFormation template or a Terraform file. Anthropic publishes copies of both in its documentation, and they show the full policy of each role.

Those copies are strictly for review. When it's time to build the setup, the customer runs the file from the Create in AWS step of the **Connect storage** dialog box in the Claude Console.